**Avoiding refetches, duplicates and late renames in SDK helpers**

A helper that accepts only an id has to fetch data again even when its caller already has that data as an object, so helpers in Anthropic's Python SDK make the object itself the parameter in that case. Keyword names count as public contract, which means they have to be decided before release. Duplicating an existing public function or parameter with a second one is also ruled out. Contributors find all three rules in the CLAUDE.md file of `anthropics/anthropic-sdk-python`.